**Question:** Our team budgets in euros, and I'd also like to pass zero to block an agent from spending anything. Are those valid values for `max_list_cost`?

**Answer:** Neither is. Claude Managed Agents (beta) rejects a budget request with a 400 error when `currency` is anything other than `USD`, when `amount` is zero or negative, or when `amount` isn't a whole number of cents, as with `"25.00"`. Write the amount as a string of US cents with no leading zeros. This Python SDK call sets a $1.25 cap:

```python
session = client.beta.sessions.create(
    agent=agent.id,
    environment_id=environment.id,
    budget={
        "type": "limit",
        "max_list_cost": {"amount": "125", "currency": "USD"},
    },
)
```

The string form exists so that no float rounding is ever applied to the amount.